A company's own data tells only half the story: that is the premise stated in the Claude marketplace listing for a plugin that links business metrics to outside information. The plugin is Orion by Gravity. Its listing follows the premise with the claim that "Orion connects your business metrics with external data sources."